**Decision guide: does the Chess Analysis plugin for Claude fit the request?**

The Chess Analysis plugin in the Claude marketplace covers two kinds of chess work, and the request usually tells you which one applies.

*A finished game.* If someone has a completed game and wants it reviewed or analyzed, the plugin's chess-analysis component is the part written for that case. The game can arrive as a PGN (a format for recording chess games), as a list of moves pasted into the chat, or as a score sheet. Typical questions it is meant for include "where did I go wrong?", "why did I lose?" and "which moves were blunders?" The description is framed around games that are over.

*A set of positions or puzzles.* If there is no full game but a handful of positions or puzzles, the plugin handles those too. The limit is twelve positions or puzzles in one PDF, so a collection of, say, ten puzzles fits in one PDF and a collection of twenty does not.

*What gets installed.* Either way, the plugin comes with two components. One is chess-analysis, described above. The other is Pagespool for Stockfish, which connects to api.pagespool.com; Stockfish is the chess engine the plugin relies on to check moves.